A `TypeError` while reading Claude model metadata in Python can come from treating the result like a dictionary. The Anthropic Python SDK returns Models API fields, `capabilities` included, as typed attributes, which do not accept brackets. Switching to dot notation fixes that error. A separate pitfall is a `None` value partway down a path, which is possible for certain entries, `context_management.compact_20260112` being one.

```python
m = client.models.retrieve("claude-opus-4-8")
if caps := m.capabilities:
    caps.image_input.supported   # works
    caps["image_input"]          # raises TypeError
```